**Three wrong assumptions about thinking blocks in token counting and Message Batches**

On Claude models with preserved thinking, such as `claude-opus-5-6` and `claude-sonnet-5-6`, a thinking block sent back in a conversation goes through the prefix check, which verifies that the content before the block is what it was when Claude produced it. A block that fails can trigger a 400 error reading "The block is bound to a different conversation". The setting `thinking.block_binding.prefix_mismatch_behavior`, used with the beta header `anthropic-beta: thinking-binding-controls-2026-08-01`, controls the outcome.

**"Counting tokens generates nothing, so the check doesn't apply."** It does apply. On the Claude API, a token counting request can be rejected with that same 400 error. The remedy carries over as well: token counting accepts `prefix_mismatch_behavior` when the request includes that beta header.

**"The count response will tell me which blocks were removed."** It won't. A Messages response sent with the beta header, from a model that supports thinking, carries `input_transformations`, an array giving each dropped block's `path` and `reason`. Claude API token counting returns no such array, so neither the blocks nor the reasons are listed.

**"My batch came back without the 400 error, so my history is intact."** That conclusion doesn't follow. A Message Batches item with `prefix_mismatch_behavior` unset never receives this error, whatever its history holds. Its invalid blocks were dropped or, on some models, possibly let through. To make such an item visible, set `params.thinking.block_binding.prefix_mismatch_behavior` to `"error"`; an item configured that way resolves as `errored` when one of its thinking blocks fails the prefix check.